**I've worked with claims data for years, so let me check my reading of the sample Acme Insurance manual in Anthropic's claude-cookbooks repo. An adjuster can't nudge a reserve up a little at a time to avoid triggering a higher authority level, correct?**

Correct. The sample manual for Acme Insurance, a made-up insurer, calls that practice "stair-stepping" and defines it in Section 6.3 as "repeated small reserve increases to avoid authority triggers." The manual prohibits it and says it is audited monthly. Each claims role in the manual has a reserve authority limit, such as $15,000 for an Adjuster I. The manual also says reserves must reflect probable ultimate exposure rather than the best case, with reviews at 30, 60 and 90 days and at any adverse development.